**Q: I asked Claude to run a Tres Finance commit and it came back with questions about mode and wallets. Why doesn't it just fire the thing?**

The tres-data-collection-commit skill in the TRES Finance plugin for Claude Code instructs Claude to follow its steps in order and not to skip the user-selection steps. Its stated reason is that "the whole point of this skill is to capture the user's collection intent before firing the mutation." The mutation is the GraphQL call that starts the commit, Tres Finance's on-chain data collection. Those selection steps ask whether you want full data or balances only, and whether to collect for all wallets or specific ones.